Consumers who want to link their favorite tools to AI instantly and without technical knowledge, enterprises seeking secure and IT-controlled AI connectivity across the organization, and developers who want to build an integration once for any compatible AI are three different groups. Anthropic's article of October 31, 2025 names all three as the audiences served by one open standard, the Model Context Protocol (MCP).